**Q: What has EvenUp's CEO said about Claude Opus 4.8?**

Rami Karabibar, CEO of the personal injury (PI) legal AI startup EvenUp, began with the difficulty of the field: "PI law presents some of the toughest challenges for AI." He then credited the model with three things, saying, "Claude Opus 4.8 delivers a new level of reasoning, reliability, and long-context performance." He also described what his company brings to the combination: "EvenUp adds PI data, domain expertise, and purpose-built workflows." These remarks appear in Anthropic's case study about EvenUp and reflect Karabibar's own assessment.